List Review Notices, part of the beta Compliance API on the Claude Platform, lists Anthropic's notices to the organizations that the API key can reach. By default the newest notices appear first.

```
GET /v1/compliance/review/notices
```

One condition limits the results: a notice is returned only if the API key can read every review case in that notice's `case_ids`.